After adding several leave-out-if-you-like fields to a calendar assistant's event tool, a developer starts seeing this message from requests to Claude Sonnet 5:

```
Schema is too complex for compilation.
```

The tool has `strict: true`, so it uses structured outputs on the Claude API, where a schema is compiled into a grammar. Each optional parameter roughly doubles a portion of that grammar's state space. On Claude Mythos Preview and models numbered 5.5 or lower, the advice is to make parameters `required` where possible. It applies both to this message and to reaching the limit of 24 optional parameters per request.

Good candidates are parameters that always have a reasonable default. If her app treats meetings as 30 minutes long unless told otherwise, she can list `duration_minutes` in `required` and have Claude Sonnet 5 provide 30 explicitly. That removes one optional parameter while the tool still receives a usable value.